`https://platform.claude.com/workspaces/default/agents/sessions/{session_id}` is the address of the trace for a Claude Managed Agents session. The last path segment is the session's ID. The segment `default` is right only for an API key in the Default workspace; a key from any other workspace needs that workspace's ID in its place. In PHP:

```php
echo "Trace: https://platform.claude.com/workspaces/default/agents/sessions/{$session->id}\n";
```